Tomás operates a Kubernetes cluster for a research lab and has sent all of Claude's coding traffic through a proxy. A colleague asks whether a session could still look up hostnames or query the cloud provider's instance information.

It could, unless Tomás blocks those routes himself. The self-hosted Agent Proxy for Claude Code, in public beta, doesn't close DNS or the cloud metadata server. Both should be blocked for the account that sessions run as or, in Kubernetes, for the pod that they run as.

A third route is specific to Kubernetes: some network plugins still let a pod reach its own node. Tomás shouldn't assume that his plugin stops this traffic. He tests all three paths, DNS, metadata and the node, to confirm that they are closed.